**My agent has to edit Word files and merge data from Excel workbooks. I planned to run it all on Python 3.13 because it's the newest one in the Managed Agents cloud sandbox. Any catch?**

Yes: the libraries you want are pre-installed for a different interpreter. Cloud sandboxes in Claude Managed Agents (beta) install common Python libraries only for the default `python3`, which is Python 3.11. That set includes NumPy, pandas and Matplotlib for data, and openpyxl, python-docx, python-pptx and pypdf for documents.

Python 3.10, 3.12 and 3.13 are installed too, but they do not come with those libraries. If nothing in your script requires 3.13, have the agent run it with `python3`, where python-docx, openpyxl and pandas are ready without an installation step.